Model Context Protocol (MCP) extensions must meet requirements for wording and for ownership. The specification of an extension needs to be written in RFC 2119 language, using keywords such as MUST, SHOULD and MAY. The extension must also be associated with a working group or an interest group. Finally, the repository's `MAINTAINERS.md` file must list at least one Extension Maintainer, the role that approves changes to the extension.